# Reading a tag report by its extremes: nothing, everything, or something odd

Tag problems in the Usage and Cost Analytics API (reports by project and project tag are in beta, header `analytics-usage-cost-2026-08-24`) can be sorted by the shape of the result.

## The project tag filter returns nothing
Compare the case of the value first, since values are case-sensitive and `Finance` differs from `finance`. Then check the tag key: a value on a key that your organization never created has no matches.

## The project tag filter returns everything
Look for an empty entry on a tag key that your organization hasn't created. That combination matches all usage.

## Every `tags.claude_apps` value is `null`
`tags.claude_apps` holds chat and session tag values. Verify three points: the grouping is `tags.claude_apps[<key>]`, the code takes the value from `claude_apps` using the stored spelling of the tag key, and the tag is allowed on chats and sessions.

## Only some `tags.claude_apps` values are `null`
No fix is called for, even with a required tag. Among the expected contents are usage from apps in which members can't set tags, usage that took place in a project without a project being recorded, and some usage from a tagged chat or session whose app didn't send the tag along.

## A value begins with `anthropic:unknown`
Here the member's Claude app did send a value, but it isn't among the tag's values. Take the text from the row, filter by it, and swap the tag grouping for `actor`. That shows whom to ask for the right value.